The `messages` array in a Claude Messages API request grows from one entry to three after a single tool call. Entry one is the original `user` question. Entry two is an `assistant` message carrying the `content` of the first response. Entry three is a `user` message with the `tool_result` block, which holds the tool's output. This example comes from `claude-opus-5-6`:

```json
"messages": [
  { "role": "user", "content": "What should I pack for Lands End today?" },
  {
    "role": "assistant",
    "content": [
      { "type": "thinking", "thinking": "", "signature": "EosnCkYICxIMMb3L" },
      {
        "type": "tool_use",
        "id": "toolu_01T1x1fJ34qAmk2tNTrN7Up6",
        "name": "get_weather",
        "input": { "city": "San Francisco" }
      }
    ]
  },
  {
    "role": "user",
    "content": [
      {
        "type": "tool_result",
        "tool_use_id": "toolu_01T1x1fJ34qAmk2tNTrN7Up6",
        "content": "Morning fog, then sun. High of 64°F, wind 15 mph."
      }
    ]
  }
]
```